Reading about people and acting on them call for different key scopes in a Claude Enterprise organization. Looking at the member list or at one member takes `read:members`. Altering a role, removing someone or signing someone out everywhere (in beta) takes `write:members`, and the `managed` role also demands `write:rbac_groups`. In the Admin API, the two reads are `GET` requests to `/v1/organizations/users` and `/v1/organizations/users/{user_id}`. A `POST` to that second path updates the role, a `DELETE` to it removes the member, and a `POST` with `/sign_out` appended performs the sign-out.